**The text block in the last response of a Claude agentic loop**

A text block is an item in `response.content` whose `type` is `"text"`. When an agentic loop (the `while` loop that runs tools for Claude) exits because `stop_reason` is no longer `"tool_use"`, the most recent response is where the natural-language answer lives. With the Anthropic Python SDK, scan the content for that block by type and read its `text` attribute.

```python
final_text = next(block for block in response.content if block.type == "text")
print(final_text.text)
```